**Who on the team can load the whole codebase into Opus 4.6?**

Ingrid administers a Claude Team plan with a mix of Standard and Premium seats. Her engineers want the largest possible working memory on Opus 4.6 in Claude Code, and a contractor who joins them has a personal Pro subscription. She needs to know who is already covered.

The feature in question is Opus 4.6 with 1M context, the 1 million token window that this model reaches through its `[1m]` variant (`/model claude-opus-4-6[1m]`). It comes included with the subscription on Max, Ultra, Team, and Enterprise plans. On Team, both Team Standard and Team Premium seats qualify, so every one of Ingrid's engineers has it without extra purchase.

The contractor's case differs. On the Pro plan, Opus 4.6 with 1M context requires usage credits.